**A teammate put a tunnel stack on this VM last month. Any risk if I run the usual `mkdir -p mcp-tunnel/config && cd mcp-tunnel` and deploy mine too?**

There is, if your teammate's Claude Enterprise MCP tunnel stack runs from a directory named `mcp-tunnel`. A second Docker Compose install under that same name replaces the existing stack's containers, and it can overwrite that stack's files as well. Find out which directory the running stack uses before you create anything. If it's `mcp-tunnel`, choose another install name for yours. Once your directory exists, create `.env` and `data` inside it and run the remaining deployment commands from there.